**Q: What tax and cost information does the rebalance memo in Anthropic's advisor plugin capture?**

The Rebalance Rationale Memo in Claude for Financial Advisors has a part called Tax & Cost Considerations, numbered 4. It records whether tax-advantaged accounts were rebalanced first, and the template gives two possible entries for that line: "yes" or "the household has none". It records estimated realized gains or losses, split into short-term and long-term (written "ST / LT"). It notes whether a wash sale check was performed across household accounts, as a yes or no with notes. Transaction costs have their own line. The plugin's README describes its output as educational and operational support for advisors, "not investment, legal, or tax advice."